A maintainer inheriting an older Model Context Protocol (MCP) client finds that it learns where to authenticate only from one response header and has no other path. He wonders whether the original author was careless.

That behavior matches the MCP spec as it stood when proposal SEP-985 was created on 2025-07-16. At that time, the spec required servers to use the HTTP `WWW-Authenticate` header, when returning a 401 Unauthorized, to indicate the location of the OAuth 2.0 protected resource metadata, the document that points the client to its authorization server.

SEP-985 proposed relaxing that requirement to align with RFC 9728: servers SHOULD send the header, and clients fall back to requesting `/.well-known/oauth-protected-resource` when it is missing. SEP-985 is Final and kept as a historical record, so the maintainer should confirm the present rules in the current MCP specification before updating the client.